Claude Tag session deletion is a capability that Anthropic announced for Enterprise organizations on December 4, 2026. It removes Claude Tag sessions along with their transcripts, so that an organization keeps only what it needs. Deletion works in two ways: automatically, once a session has been inactive for a set period, or one session at a time through a Compliance API endpoint that is in beta.